A community moderation assistant has a custom tool that returns forum posts, and those posts are full of links written by strangers. The developer wants Claude to open pages that moderators paste, but not ones that merely show up in the returned posts.

Claude's web fetch tool can fetch URLs that appeared earlier in user messages, in client-side tool results (output that the application sends back from its own tools), or in previous web search or web fetch results. The optional `url_sources` parameter removes the second source:

```json
{
  "type": "web_fetch_20250910",
  "name": "web_fetch",
  "url_sources": {
    "client_tool_results": { "type": "none" }
  }
}
```

With this definition in the Messages API request, a URL found only in client-side tool results is not fetched. A link that a moderator types into a user message still qualifies.